**Q: Which phrases trigger the process-letter skill? Is there a slash command?**

A: The process-letter skill, in the Investment Banking plugin of Anthropic's anthropics/financial-services repository, lists six trigger phrases in its description: "process letter", "bid instructions", "IOI letter", "bid procedures", "final round letter" and "management meeting invite". IOI stands for indication of interest, the first-round submission from a prospective buyer. A slash command exists as well. The plugin's README describes it as producing bid instructions and process correspondence, and it takes the deal as its argument:

```
/process-letter [deal]
```